**The Norton plugin for Claude: an overview**

Norton is a plugin listed in the Claude marketplace with the tagline "Verify scams from web & email". A plugin in this sense is an add-on that a user attaches to Claude, and the Norton listing offers it through an "Add to Claude" button. Norton describes the plugin as bringing real-time, AI-powered scam detection directly into conversations with Claude, and it names the Norton Genie AI assistant as the technology behind it.

The core use, as Norton presents it, is checking material that looks suspicious. A user can share an email, a text, a message, an image or a link, and the plugin returns instant analysis along with cyber safety guidance. Norton's stated aim is to help people avoid phishing, scams and malicious content before they click.

A second use is broader. Norton says that users can ask everyday questions on four subjects: security, privacy, identity protection and device performance. The answers arrive in the Claude chat the user already has open, and Norton calls them "trusted answers right where you're already chatting."

These capabilities are Norton's own description of its plugin. Together they cover two kinds of request inside one Claude conversation: submitting a specific item for a scam check, and asking a general question about staying safe or keeping a device running well.